A teammate has left, and the engineering manager faces thirty open tickets that need a new owner. Opening them one by one would take the afternoon. The Canopy build plan, which specifies a JIRA-like project management app in Anthropic's archived riv2025-long-horizon-coding-agent-demo repository, covers this case with bulk operations, actions applied to many issues at once. In the app as specified, the manager selects multiple issues with checkboxes or Cmd+click, or selects all visible issues. A selection count indicator shows how many are chosen, and a clear selection button resets the choice. A bulk update can then change assignee, priority, labels, sprint or status, so setting a new assignee handles all thirty. Bulk delete is also specified, and it comes with a confirmation.